**`input.url` arrives unmodified**

`input.url`, the address a driver's `navigate` receives in Claude's browser toolset (beta, Python and TypeScript SDKs), is not normalized by the SDK. A scheme-less value such as `example.com` shows up as written. If your URL policy added `https://` before checking the host, `navigate` should use the identical test, so the browser opens what was checked. The example test in Python:

```python
import re

SCHEME_PREFIX = re.compile(r"[a-z][a-z0-9+.-]*:", re.IGNORECASE)
with_scheme = url if SCHEME_PREFIX.match(url) else f"https://{url}"
```

Remember that `input.url` may also be `"back"`, `"forward"` or `"reload"`.